Around a year and a half was needed to persuade engineers that a global developer platform might be a good idea, by the account of Rodrigue Schäfer, the executive who serves as Vice President of Platform at Delivery Hero. The difficulty came from history: the company's local brands had long held near-total autonomy over technical choices, and many had been independent startups until they were acquired. When centralization started around 2021, the Claude case study on Delivery Hero reports, build systems, infrastructure setups and preferences differed from team to team.